An organization with a high violation rate that has also not implemented Anthropic's safety recommendations for serving minors may be asked by Anthropic to implement them. This applies to organizations whose products incorporate Anthropic's API(s) and are used directly by minors. Anthropic checks whether such organizations comply with the safeguards in its Guidelines for Organizations Serving Minors through periodic audits.